**Content mode for OpenTelemetry in the Anthropic Ruby SDK: symbol or string, and which hash holds it?**

Write it as a symbol, and nest it under `traces:`. The content mode is one of the tracing settings of the client, and its full path is the `open_telemetry:` option of `Anthropic::Client.new`, then `traces:`, then `content_mode:`. This line selects the `:content` mode:

```ruby
client = Anthropic::Client.new(open_telemetry: {tracer_provider: OpenTelemetry.tracer_provider, traces: {content_mode: :content}})
```

Reading the braces from the outside in, the `open_telemetry:` hash has two keys, `tracer_provider:` and `traces:`. Only the inner `traces:` hash contains `content_mode:`, so that key sits one level deeper than `tracer_provider:` does.